**Troubleshooting a Ruby event loop for Claude Managed Agents**

These entries cover loops built on `client.beta.sessions.events.stream_events(session.id)` in the Ruby SDK's beta namespace.

*Symptom: events arrive, but the agent's text is never printed.*
Check how the type is compared. `event.type` returns a Symbol, so a test against the string `"agent.message"` does not match. Write `in :"agent.message"` inside `case event.type`, keep an `else` branch for the types you ignore, and print the text block by block:

```ruby
case event.type
in :"agent.message"
  event.content.each { |block| print block.text }
else
  # ignore other event types
end
```

*Symptom: the earliest events of a run are missing.*
Look at whether the `user.message` went out before the stream existed. Anything that occurs before the stream opens is not delivered on it. Call `stream_events` first, then `client.beta.sessions.events.send_` (with the trailing underscore), then `stream.each`.

*Symptom: the program exits after an error while the session still has work open.*
A `break` in the `:"session.error"` branch causes this. Work can remain open after such an event, so log it and read on. The expression `event.error&.message || "unknown"` supplies a fallback when there is no message. The event that calls for an unconditional `break` is `:"session.status_terminated"`.

*Symptom: after a reconnect, the session waits and nothing moves.*
A tool call may have paused before the new stream opened, in which case the live stream will not deliver it. List the history with `client.beta.sessions.events.list(session.id)` and look for a call whose `evaluated_permission` is `ask` with neither a confirmation nor a result. That call still needs a `user.tool_confirmation` event carrying `"allow"` or `"deny"`.